Each time Claude API context editing clears old tool uses or thinking, the cached conversation is rewritten, so frequent small clears keep paying for cache writes while freeing little space. Two settings keep this in check. A high trigger makes clearing rare, concentrating it into a few large batches. A floor on how much must be removed causes any clear too small to justify its cache write to be skipped; that floor is set with `clear_at_least`.